Landlords using a move-out inspection app see a stepper with stages such as "photos", "damage list" and "summary". The developer advances it by scanning the agent's prose for words like "finished", which misfires often.

When the job is a workflow run in Claude Managed Agents, dedicated events drive the stepper:

| Purpose | Events |
| --- | --- |
| Lifecycle | `workflow_run.created`, `workflow_run.status_running`, `workflow_run.status_idle`, `workflow_run.status_ended` |
| Phases | `workflow_run.phase_started`, `workflow_run.phase_ended` |
| Errors | `workflow_run.error` |

The stepper highlights a stage on `workflow_run.phase_started` and ticks it off on `workflow_run.phase_ended`. The final screen waits for `workflow_run.status_ended`, which carries `result`. An idle run has not ended.

`workflow_run.error` has two meanings: the server reports an error of a run, or it reports a start that it refused. The error handler should not assume that a run was already under way.